`POST https://zoom.us/oauth/token` is the first call on the way to a Zoom ZAK token (Zoom Access Key), as shown in the Zoom plugin for Claude. It obtains an OAuth access token. The request sends the Base64-encoded `client_id:client_secret` pair in a Basic `Authorization` header and uses the `authorization_code` grant, with the authorization code and redirect URI in the body.

```bash
curl -X POST "https://zoom.us/oauth/token" \
  -H "Authorization: Basic {BASE64(client_id:client_secret)}" \
  -d "grant_type=authorization_code&code={auth_code}&redirect_uri={redirect_uri}"
```